**A teammate's pull request enables Claude's browser use with a `tools` entry that holds nothing but a `type`. Is it incomplete?**

It's complete as written. The browser use tool, which lets Claude navigate, read, and interact with webpages in a browser your application runs, is switched on by one object in the `tools` array of a Messages API request:

```json
{"type": "browser_toolset_20260801"}
```

The entry has no `name` field, so there is nothing for your teammate to add. That lone object stands for a whole toolset: by default Claude receives 27 member tools from it, which are the individual browser operations it can call. The request also needs a model that supports the tool, for example `claude-opus-5-6`.